Marcus installed a Claude plugin from his terminal on Monday. On Tuesday he opened claude.ai to use it while drafting release notes and couldn't find it anywhere.

Plugin sync between claude.ai and Claude Code travels in one direction. A plugin installed from the Claude Code command line isn't added to your claude.ai account, and chat and Cowork read plugins from that account. Going the other way works: a plugin installed on your account, including one added from the directory on claude.ai, appears in Claude Code as a synced plugin.

To have the plugin in both places, Marcus should install it on his account through the plugins page at claude.ai/customize/plugins. It won't show up in a Claude Code session he already has open, because synced plugins arrive at the next session start.